**Is `MessageParam` the parent class of `UserMessageParam` in PHP?**

*I figured the new role classes extend it, so my existing type declarations should carry on working.*

They won't. In the Claude PHP SDK for API version `2026-10-21`, no object is a `MessageParam`. An `instanceof MessageParam` test is false, and a parameter or return type that names it makes PHP throw a `TypeError`. Spell out the three classes:

```php
function send(UserMessageParam|AssistantMessageParam|SystemMessageParam $message): void {}
```

Two construction patterns break as well. `MessageParam::fromArray()` and `(new MessageParam())->withContent()` both throw "Call to undefined method". Move those calls to the class for the role, such as `UserMessageParam`, which sets `role` without your help.